**We've been iterating on a UI with dozens of screenshots, and now Claude Code mentions a limit for "many-image requests". How do I get going again?**

The full message looks like this:

```text
An image in the conversation exceeds the dimension limit for many-image requests (3000px). Run /compact to remove old images from context, or start a new session.
```

If the message names `/compact`, run it at the Claude Code prompt to remove old images from context. Otherwise, start a new session with fewer images. The API's dimension limit is 3000 pixels on the longest edge when more than 20 images are in context, compared with 8000 pixels for a single image. The pixel number in the message is the limit named in the API's error.